Safety Cases IAM actions apply to the entire account on Claude Platform on AWS and are granted with `Resource: "*"`. The group consists of `RevealAccountComplianceReviewCases`, `RevealAccountComplianceReviewNotices`, `RevealAccountComplianceReviewItem`, and `RespondToAccountComplianceReviewCase`, which authorize the API for reviewing messages that automated safety monitoring flagged. A grant cannot be confined to one workspace's or one region's Safety Cases. Reserve these actions for principals who are trusted with every Safety Case and flagged message in the organization.